**Stopping gaps from being filled in when Claude drafts commentary**

Some variances aren't explained by the data, and others still await the budget owner's confirmation. Wording like this tells Claude how to treat them:

```
Where the data doesn't explain a variance, or the budget owner still has to confirm something, mark it "To confirm" instead of filling it in. List the assumptions you made at the end.
```

Gap handling is one of three parts of a good variance commentary request. The others say who will read it and in what form, and which sources to use, citing the export row per figure in template order.